**The `zoom-oauth` skill's folder layout**

`zoom-oauth` is the Zoom authentication reference skill in the partner-built Zoom plugin, which lives in Anthropic's knowledge-work-plugins repository. Beside its main `SKILL.md`, the skill keeps supporting documentation in four folders under `oauth/`. The `concepts/` folder explains core OAuth concepts, `examples/` holds complete working code, and `troubleshooting/` contains problem-solving guides. The fourth folder, `references/`, has three files: `oauth-errors.md` (the complete error code reference), `classic-scopes.md` and `granular-scopes.md`.